**Q: How far does the training data go for the 4.6 models?**

It goes up until August 2025 for both of them. Claude Sonnet 4.6 and Claude Opus 4.6 share that knowledge cutoff, which is the date up to which a model's training data runs. For context, August 2025 is one month later than the July 2025 cutoff of Claude Haiku 4.5 and earlier than the January 2026 cutoff of Claude Opus 4.7. In practice, Sonnet 4.6 and Opus 4.6 may not be aware of events or information from after August 2025, so a question about something from late 2025 or 2026 may not get an accurate answer from either model.